Configuring Workload Identity Federation, the feature that authenticates workloads to the Claude API with short-lived tokens, starts with a permission check: you must hold the admin role in your Anthropic organization. You also need an identity provider that supports OpenID Connect (OIDC) and exposes a reachable JWKS endpoint, where JWKS means the public keys used to verify token signatures. For air-gapped clusters, a JWKS document that you can paste takes the place of the endpoint. Finally, the workload itself must be able to obtain an identity token from that provider.